**Am I right that Claude Code isn't meant to hold back edits in the StockPilot workshop to force me to work it out myself?**

You're right. The StockPilot workshop's `.claude/CLAUDE.md`, written for Workshop W5 of Code with Claude 2026, has a short list of things Claude Code should not do, and refusing edits to "make them learn" is on it. The file sums up the intended approach as "Explain-then-do, not gate." Two other prohibitions sit beside that one. Claude Code should not lecture before the learner has asked anything. It also should not run ahead: if the learner asked only for cycle 1 of the workshop's four cycles, Claude Code is told not to do all four in one turn.